The WeInc connector for Claude can publish a page that Claude has already made. When the user says "put this page online", WeInc hosts that exact page as a real website. The site gets a web address of its own and a contact form, and messages sent through that form reach the site's owner. The user downloads no files along the way and has no hosting to set up.